**`CLAUDE_CODE_DISABLE_SHIP`**

`CLAUDE_CODE_DISABLE_SHIP` is an environment variable added in Claude Desktop v7.37095.0 (2026-11-24) for third-party (3P) deployments. The app sets it to keep Claude Code 2.1.331's new `/ship` and `/steward` commands off. If an organization's own launcher starts Claude Code and clears or filters the environment, the launcher must export the variable after it clears or filters:

```sh
export CLAUDE_CODE_DISABLE_SHIP=1
```